Suppose all the agents in Claude Code workflows should share one model, while subagents outside workflows stay on their own models. Claude Code 2.1.296 (October 9, 2026) added a way to make that split with an environment variable. The one to set is `CLAUDE_CODE_WORKFLOW_SUBAGENT_MODEL`, which applies to workflow agents and leaves the other subagents' models alone.